Faced with a list of scheduled instructions for Claude, a site reliability engineer asks whether he can paste them all into the incident channel this afternoon, starting with whatever involves waking people up.

The `templates/routines.md` file in Anthropic's oncall-kit repository says no, because the order of installation matters. Its wording is "read-only routines first; paging last, after the shadow period." A routine is a standing instruction that a human pastes into the channel. The weekly handoff and the morning sitrep are both marked read-only, so they belong at the start.

The shadow period is the stretch in which Claude's alert diagnoses go to a review channel instead of each alert's thread and are graded daily per `eval/replay.md`. The engineer pastes the read-only routines now, runs the shadow period, and leaves paging until that period is over.